`comparison.json` is the output of the blind comparator in skill-creator, a skill in Anthropic's claude-plugins-official GitHub repository. It is located at `<grading-dir>/comparison-N.json`. The file compares two outputs, labeled A and B, and has five keys: `winner`, `reasoning`, `rubric`, `output_quality` and `expectation_results`. The first two look like this in the schema example:

```json
"winner": "A",
"reasoning": "Output A provides a complete solution with proper formatting and all required fields. Output B is missing the date field and has formatting inconsistencies.",
```